Claude Opus 5.5 and Claude Sonnet 5.5 read from the prompt cache at 0.05x the input price, while Claude Haiku 5.5 reads at 0.1x. On all three, writing to the 5-minute cache costs 1.25x the input price. At list prices, one write therefore equals 25 reads on Claude Opus 5.5 and Claude Sonnet 5.5, and 12.5 reads on Claude Haiku 5.5. These ratios show how much more the affected part of a prefix costs on the Claude API after a change invalidates it.